When a seller needs to know which deals deserve attention first, where the risks sit, and what to do over the coming week, Claude Cowork can answer all three through one pipeline-health analysis. The output ranks deals, calls out risks, and ends in a weekly action plan. The skill that runs this analysis is `/pipeline-review`, which ships with the Sales plugin.